Leaner infrastructure and tighter control over the handling of customer data are the benefits that Damiano Bolzoni, CTO of the cybersecurity company Kai, ties to using fewer vendors. A second gain showed up when Kai evaluated models: its team could test model quality on real workflows instead of working through procurement and security setup, because identity, access control, and logging patterns already existed. Both points concern Kai's decision to reach Claude through Amazon Bedrock.